The engineering lead of a benefits program maintains an aging application that residents depend on every day. His team has a long list of parts to rebuild and wants an AI tool meant for that kind of work in government.

Claude Code, one of two products that Anthropic brought to Claude for Government Desktop in public beta on July 7, 2026, is the one aimed at his team. According to Anthropic, Claude Code lets public sector teams build and modernize the software systems that underpin public services. That description covers both new development and updates to existing systems. The other product in the launch, Claude Cowork, is aimed at agency staff working with files on the desktop. Claude for Government Desktop is built on the same application that commercial customers use and is delivered through a FedRAMP High authorized environment.